**Module scripts that run before Zoom's CDN SDK has loaded**

Code inside `<script type="module">` can run before the CDN copy of the Zoom Video SDK for Web has finished loading, leaving the `WebVideoSDK` global undefined. The fix in the video-sdk/web skill of the Zoom plugin (Anthropic's knowledge-work-plugins repository) is to check for that global every 100 ms, give up with the error 'SDK failed to load' once the timeout passes (10000 by default), and read `WebVideoSDK.default` only afterwards. The skill defines this polling as a helper function named `waitForSDK`.

```javascript
await waitForSDK();  // waitForSDK(timeout = 10000)
const ZoomVideo = WebVideoSDK.default;
```